The `/v1/organizations/rbac_roles` endpoints of the Admin API describe the custom roles of a Claude Enterprise (claude.ai) organization. They return a catalog of roles together with the permissions that each role grants, and the catalog belongs to the calling organization alone. A listed role was either defined in claude.ai organization settings or provisioned by Anthropic. These endpoints are read-only, so they cannot create or change a role. Claude Console (Claude Platform) organizations do not have access to them.